**Pull request thread: "Show the deployed commit on the release page"**

*Context: the release page reads a GitHub-connected marketplace through the Plugins API for Claude Enterprise organizations. The change prints `last_sync_read_sha` under the heading "Deployed commit" and `last_sync_ended_at` under "Deployed at".*

**Reviewer:** The first heading promises too much. `last_sync_read_sha` is the commit the last synchronization read from the repository. The plugin versions members are served may have come from a different commit. "Last commit read" is accurate.

**Author:** Renamed. Can the timestamp stay?

**Reviewer:** It marks the end of the most recent synchronization attempt, and failed attempts count too. For a connected repository that has not synchronized yet, it holds the time the marketplace was created, so a date there doesn't show that anything was synchronized.

**Author:** What tells us the outcome?

**Reviewer:** `sync_status`. It is `success`, `in_progress`, or one of four failures: `failed_content`, `failed_transient`, `failed_auth` and `failed_limits`. It stays `null` until the first attempt.

**Author:** The page also lists a marketplace whose `source` is `manual`. I render `null` as "waiting for first sync".

**Reviewer:** That label would stay forever, since a synchronization is never attempted for a `manual` marketplace. Hide the block for it. Your formatter also needs to accept `null` in `last_sync_ended_at` and `last_sync_read_sha`, which is what both contain when a marketplace is not synchronized.

**Author:** The page now shows "Last sync attempt", with the status beside the time and the commit below it.